**Q: Can Claude Code give up sooner when a connection sends literally nothing, without changing how long it waits for parsed events?**

Yes, use `CLAUDE_BYTE_STREAM_IDLE_TIMEOUT_MS`. It sets the timeout of Claude Code's byte-level watchdog, which aborts a streaming response when no bytes arrive on the wire, and it leaves the event-level watchdog (no response events parse) unchanged. The value is clamped to between 10 seconds and 30 minutes.

If you also set `CLAUDE_STREAM_IDLE_TIMEOUT_MS`, which covers both watchdogs, the byte-specific variable wins for the byte-level watchdog:

```bash
export CLAUDE_STREAM_IDLE_TIMEOUT_MS=600000
export CLAUDE_BYTE_STREAM_IDLE_TIMEOUT_MS=60000
```

Here the event-level watchdog waits 10 minutes and the byte-level one waits 1 minute. The byte-level watchdog doesn't run on Google Cloud's Agent Platform or Microsoft Foundry and is opt-in on Amazon Bedrock.